MCP tools that demand authentication get their credentials from a vault in the Claude Managed Agents beta. A vault stores OAuth credentials, and the link to it is made in the request that creates the session. This Python call makes that link, although Amazon Bedrock users should expect most such samples to need changes:

```python
session = client.beta.sessions.create(
    agent=agent.id, environment_id=environment.id, vault_ids=[vault.id]
)
```

The argument doing the work is `vault_ids`. Go developers write it as `VaultIDs`, C# developers as `VaultIds`, PHP developers as `vaultIDs` and Java developers as `vaultIds`.